**Why does my chat-style coding assistant burn more tokens than my background agent, when both run Claude Opus 4.8?**

That difference is expected. Claude Opus 4.8 tends to spend more tokens in interactive, synchronous coding agents, where the user sends several turns, than in autonomous, asynchronous agents that receive a single user turn. The main cause is that the model does more reasoning after user turns.

Those tokens can buy something useful. In long interactive coding sessions, the added reasoning can improve long-horizon coherence (staying on track across an extended task), instruction following, and coding capability. The tradeoff is higher token usage, so compare the two product shapes on the quality of results as well as on spend.